**Q: The Website Auditor plugin only looks at how a site appears in Claude, since it's on the Claude marketplace. Correct?**

No, its coverage is wider in two ways. First, Website Auditor checks and monitors how a website shows up in four AI assistants: ChatGPT, Perplexity, Claude and Gemini. Claude is only one of them. Second, the plugin pairs those AI assistant checks with a standard technical audit, which according to its marketplace listing covers SEO, security headers, broken links and performance. The AI assistant side is described as both checking and monitoring, so the plugin can keep watch on a site's appearance in those assistants as well as look at it once.